Cloud architect Lena's company already buys much of its compute through AWS, and she would like model calls from the Claude Code tasks running on company hosts to go there too.

In a Claude Code self-hosted environment (public beta on Team and Enterprise plans, off by default), sessions use the Anthropic API for model inference by default. Lena can configure a runner, the program on her hosts that executes sessions, to send model requests to Amazon Bedrock or to Google Cloud's Agent Platform.

Two consequences come with that choice. Session content goes to Anthropic in both cases, so rerouting inference does not change that. And on a runner configured for Bedrock or Agent Platform, server-managed settings and organization policies from claude.ai don't reach sessions. If her administrators rely on those settings and policies, she should weigh that loss before switching.